A build engineer runs a Python cleanup agent unattended in `bypassPermissions` mode, where Claude Code approves most calls on its own. The agent needs the shell for compiling and listing files, but she doesn't want it issuing `rm` commands.

She can use a scoped deny rule in the Claude Agent SDK, which names a tool plus a pattern:

```python
disallowed_tools=["Bash(rm *)"]
```

`Bash` stays available. Calls that match `rm *` are denied in every permission mode, `bypassPermissions` included.

The match is against the command as written. A call to `/bin/rm` doesn't fit the pattern, so it falls through to the permission mode like any other `Bash` call. If she decides the agent can do without a shell, the bare entry `disallowed_tools=["Bash"]` removes the tool definition from the request.